The agent object returned by Create Agent (`POST /v1/agents`, Managed Agents beta of the Claude API) holds more than its `id`, timestamps and `version`. A sample response also contains `name`, `description`, `system`, `metadata`, `model`, `multiagent`, `tools`, `skills`, `mcp_servers` and `execution_identity`. The last of these appears in the sample as an object with the type `service_account`.

```json
"execution_identity": {
  "type": "service_account"
}
```